**Architecture review questions: a gateway that routes between Claude models**

An internal gateway forwards conversations to different Claude models and rewrites some request fields on the way. The conversations include thinking blocks, which carry Claude's reasoning, and rely on the prompt cache for tools, system prompt and messages.

**1. Can the gateway switch models mid-conversation without side effects?**
Not reliably. A thinking block can be dropped after a model switch, and also after an edit to the history. The preserved thinking rules govern both. Once a block is dropped, cached messages miss from that block on.

**2. Which targets retain all earlier-turn thinking by default?**
Among Opus models: Claude Opus 4.5, 4.6, 4.7, 4.8, 5, 5.5 and 5.6. Among Sonnet models: Claude Sonnet 4.6, 5, 5.5 and 5.6. The rest are Claude Haiku 5.5; Claude Fable 5, 5.1 and 5.2; and Claude Mythos Preview, 5, 5.1 and 5.2.

**3. May it fill in omitted fields or change what callers see?**
Yes. Writing a value that equals its default keeps the whole cache, and so does changing the thinking `display` value.

**4. Which rewrites put the cached tools and system prompt at risk?**
Changing `thinking.type` or `budget_tokens` can, depending on the model. Changing top-level effort can on Claude Fable 5, Claude Mythos 5, Claude Opus 5, Claude Sonnet 5 and earlier models. On other Claude models an effort change spares tools and system prompt, though messages can miss.

**5. Which backends is the feature stable on?**
Thinking context and caching is stable on Microsoft Foundry, the Claude API, Claude Platform on AWS, Amazon Bedrock, Amazon Bedrock (bedrock-runtime), and Claude Models on Google Cloud in both Anthropic managed and Google managed forms. It is eligible for zero data retention (ZDR), with restrictions for Covered Models.